The Didit MCP server supports both investigation work and account tracking, according to its Claude marketplace listing. Users can run investigations across cases, blocklists and review queues. They can also track billing, credit balance and live conversion rates. The server is a Model Context Protocol (MCP) server that the listing describes as giving Claude access to an identity and fraud stack over natural language.